Daylight Security offers an integration with the Claude Compliance API, the Anthropic interface that lets security and compliance platforms monitor Claude activity. The integration monitors Claude usage in an organization for security investigations and compliance purposes. The Compliance API is available to Claude Enterprise plans and Claude Platform customers, and Daylight Security provides a setup guide for connecting to it.